**Why Workforce Identity users of Claude Desktop on 3P aren't asked to sign in repeatedly**

Silent renewal, meaning a refreshed session with no new prompt for the user, depends on a refresh token from the company's identity provider. When someone signs in to Google Cloud's Agent Platform (previously Vertex AI) through Workforce Identity in Claude Desktop on 3P, the app obtains that refresh token by including one particular scope in its request to the identity provider. The scope is `offline_access`. An identity provider that refuses the scope on this client needs the `omitOfflineAccess` workaround in `inferenceVertexWorkforceOidc`.